**Q: I'm drawing an architecture diagram for Claude Platform on AWS. Which boxes get labeled "Anthropic" and which get "AWS"?**

Label the service itself and the models "Anthropic." Anthropic operates Claude Platform on AWS, and Claude models run on Anthropic-managed infrastructure. Three boxes belong to AWS: the authentication layer (SigV4 or an API key), IAM-based access control, and billing through AWS Marketplace.

The product is a commercial integration, meaning it lets you access and pay for Claude through your AWS account while Anthropic keeps running the service. If you have an Amazon Bedrock diagram, don't reuse its labels, because on Bedrock AWS operates the inference stack.